A pull request opened by a bot gets automatic attention from PR Steward only once one of its checks has failed, and only in a repository that qualifies. The repository has to be hosted on github.com, have PR Steward set to **On**, and list the bot. If any of those is missing, the bot's pull requests are skipped. PR Steward is Anthropic's pull request repair agent, available in public beta to Claude organizations on Team or Enterprise plans.